A `used_credits` value of `500` with a USD `currency` means $5.00, because the `/usage` report states usage-credit amounts in minor currency units. These amounts live in the `extra_usage` block under `rate_limits` in `SDKUsageReport`, the TypeScript Agent SDK's experimental report type (v0.3.273 or later). The block appears for plans that have usage credits and covers the billing period's spend and cap according to the server. Alongside `used_credits` and the optional `currency`, it has `monthly_limit`, `utilization` and `is_enabled`. A `false` in `is_enabled` signals that usage credits currently can't pay for requests.